The single-rule compiler, `compile_single_rule`, in the Claude Cookbook guide "Content policy enforcement with Claude" may return more than one rule for one policy sentence, and that is legitimate. Its prompt tells Claude not to collapse or drop any part of the sentence. Take the guide's synthetic example: "Sign-up bonus offers greater than $1000 must be flagged for review, and in New Jersey they are blocked outright." That sentence holds two outcomes, a general flag and a block in one state, and each became its own rule.